**Q: Doesn't the month-end-prep skill just look for uncategorized transactions the same way in every accounting system?**

It doesn't. The skill, from Anthropic's small-business plugin, uses each ledger's own "needs attention" signal, and these differ. For QuickBooks, it flags uncategorized lines, meaning those marked "Uncategorized," left blank or marked "Ask My Accountant," along with the QuickBooks Needs Review flag. For Xero, the signal is bank lines that are still unreconciled at month end. For Zoho Books, it is the `uncategorized_transactions` count on each bank account. These flags are raised immediately in Step 2, when the profit and loss report and the register are pulled from the ledger.